Every month a regional bakery chain collects sales figures from its shops. The developer of its back-office tool wants Claude to find which products are slipping, produce a summary file for managers, and rework the calculation when a first attempt turns out wrong. Pasting numbers into a prompt yields only prose, with nothing computed by a program.

Those three goals match what the code execution tool on Claude Platform is for: analyzing data, generating files, and iterating on solutions. Claude does this work by running Python and Bash in a sandboxed container, and the Claude API executes these tool calls in a server-side agentic loop.

A long turn may be paused with `stop_reason: "pause_turn"`. To continue, send a new request with the returned content as an assistant message. With many shops to process, batch requests are an option too: all server tools support batch processing, and running analysis code over many files is a common batch workload.